A financial-modeling assistant on the Claude API handles quick clarifying questions and demanding analysis in the same long chat. To keep the easy turns fast, its developer lowers the request's top-level effort setting for those turns and raises it again for hard ones. The replies that follow each change start more slowly than expected.

Effort is a tradeoff setting that exchanges capability for seconds. Changing it at the top level changes a request setting, and that can restart the prompt cache, forcing the model to reprocess a conversation it could otherwise have read from the cache.

The cache-friendly alternative is per-message effort, the append-only form of the same adjustment. The developer leaves the top-level effort fixed for the conversation and uses per-message effort when a turn needs a different level. Availability and parameters should be checked first, and the effect on answer quality should be tested on an eval.